**Q: What triggers stopping a trial early in the clinical-trial-protocol skill? Are the cutoffs fixed?**

Only the futility cutoff is given as a number. The Section 10.6 guidance in Anthropic's clinical-trial-protocol skill (anthropics/healthcare repository) sets out three kinds of stopping rules:

- **Safety:** excess serious adverse events (SAEs), specific Grade 4 toxicities, or deaths exceeding a threshold. The guidance supplies no safety values. Placeholders such as `[threshold-fold increase]` and `>[X]%` are left for each protocol to fill in.
- **Futility:** conditional power below 20%.
- **Efficacy:** results cross a pre-specified boundary.